**Does the Default environment give Claude Code cloud sessions the whole internet? And should I customize it before my first task?**

No on both counts. A cloud environment is the saved configuration that governs network access and session startup, and the one named **Default** is set to **Limited** network access. Under that level, Claude Code cloud sessions can reach common package registries and other allowlisted domains. That is enough to begin, since **Default** works unchanged for a first project. When your needs grow, either edit it or create additional environments. Doing so lets you change the network access, add environment variables, or have a setup script run before sessions start.